A documentary assistant has finished a rough cut and now owes three people three different things. The director wants something to click and watch, the distributor wants a subtitle file, and the finishing editor wants to keep working in other software. The publish and export feature of the Descript plugin for Claude offers an output for each. For the director, it can create a shareable video link. For the distributor, it can export SRT subtitles. For the editor, it can send an editable timeline to Premiere Pro, DaVinci Resolve, or Final Cut Pro. The assistant asks Claude for whichever output is needed. The plugin's listed tools include `publish_project`, `export_transcript`, and `export_timeline`.